Token counting and other features an application relies on deserve a support check before it changes Amazon Bedrock endpoints. The change becomes necessary when the application calls `bedrock-mantle` and Claude Sonnet 5.6 is missing from that endpoint's supported models. In that case the destination is `bedrock-runtime`, the endpoint behind the `InvokeModel` and `Converse` APIs. Requests to `bedrock-runtime` name Claude Sonnet 5.6 with the Bedrock form of the model ID, `global.anthropic.claude-sonnet-5-6`, rather than the shorter ID used on the Claude API.